Clicking the wrong element entirely is a failure that Anthropic's May 13, 2026 guide "Best practices for computer and browser use with Claude" traces to three likely causes: an ambiguous instruction, such as "click Submit" when several submit-like buttons exist; visually similar elements near the target; and a UI too complex for a single instruction. For the Claude 4.6 family and Opus 4.7, the guide suggests more specific prompts with positional context, breaking complex interactions into smaller steps, and supplying additional context about the page layout.